SEP-1699, a Model Context Protocol (MCP) proposal created on 2025-10-22, was written to remove a restriction in the Streamable HTTP transport. At that time the transport specification did not allow a server to close a connection while it was still computing a result. The consequence was that servers had to maintain potentially long-running connections, unless the client disconnected first. SEP-1699 is now Final and kept as a historical record, and the current MCP specification holds the authoritative rules.